**Q: I don't use a claude.ai account to sign in to Claude Code. Does that mean I lose my community marketplace plugins now that it's deprecated?**

Not necessarily. Switching to a plugin's claude.ai copy is only for people who sign in with a claude.ai account, but there is a fallback. It covers three cases: you sign in another way, the plugin isn't on claude.ai, or it doesn't sync. Look for the plugin in the official `claude-plugins-official` marketplace or in its author's own marketplace, and install it from there. Then turn off the `claude-community` copy in your shell:

```
claude plugin disable <plugin>@claude-community
```

For a plugin installed at project scope, run it in the project with `--scope local` to disable it just for you.